A freelance developer named Tomás has been asked by a yoga studio to add live video classes to its mobile app. Before quoting a price, he needs to know whether the studio's current project setup will work with Zoom's meeting library. The app was built with Expo.

The React Native setup guide in the Meeting SDK skill of the partner-built Zoom plugin (GitHub repository anthropics/knowledge-work-plugins) sets two boundaries for `@zoom/meetingsdk-react-native`, the Zoom Meeting SDK wrapper. React Native support is currently documented up to version `0.75.4`, and Expo is currently not supported.

For Tomás, the Expo project falls outside what the wrapper currently supports, and his quote has to account for that. He also checks the app's React Native version, since anything newer than `0.75.4` lies beyond the documented range.